Captions for a museum audio guide are generated by a short Python script that takes `content[0].text` from each Messages API reply and writes it to a file. After the move to Claude Sonnet 5.6, the script breaks on certain exhibits and works on others, even though the request never mentions reasoning.

The cause is block order. A response is a list of content blocks, and on Claude Sonnet 5.6 any response can begin with `thinking` blocks, which come from the model's reasoning. A request that omits `thinking` still runs with thinking on this model. When a `thinking` block sits in position zero, code that expects text there fails.

The script should pick blocks by their `type` and ignore position:

```python
for block in response.content:
    if block.type == "text":
        print(block.text)
```

This loop works whether a `thinking` block comes first or not.